A test in Ingrid's deployment pipeline fails every run. It creates an agent, compares the tool settings that come back with the ones it sent, and finds fields in the response that she never wrote.

This is expected with Claude Managed Agents on Amazon Bedrock (beta). In the agent object returned by `POST /anthropic/v1/agents`, `tools` has every default filled in. Suppose Ingrid sends this entry for the memory toolset, which gives the agent its memory tools:

```json
{"type": "memory_toolset_20261030"}
```

The returned entry includes a resolved `default_config`, whose defaults are `enabled` true and `permission_policy` `always_allow`. Its `configs` array lists the entries that the request sent, in the request's order, and is empty if the request sent none. An empty `configs` therefore does not mean that the tools are off.

Ingrid rewrites the test to compare only the values she set, pairing `configs` entries by position.